**Questions and answers: unexpected behavior around the Claude Code status line**

The status line is the bar at the bottom of Claude Code that shows the output of the script named in the `statusLine` setting.

**`claude --debug` logged `Status line command skipped: workspace trust not accepted`. What now?**
Claude Code writes that message as long as workspace trust has not been granted, and it does not run your command during that time. Restart Claude Code and accept the trust dialog to enable the status line.

**My script sometimes never finishes its run. Who stopped it?**
Claude Code may have. When a new status line update triggers while a slow script is still working, the run in progress is cancelled.

**The bar shows scrambled characters. What should I try?**
Cut the script back to plain text output, without ANSI colors or OSC 8 links. Simplifying in this way is the suggested remedy for corrupted text.

**A token count appeared at the right of the row, and my script doesn't print one.**
Verbose mode adds it. Outside fullscreen rendering, the right side of the status line row is the notification area, and enabling verbose mode puts a token counter there. It gives your context size according to the last API response. The count next to the spinner is a per-turn figure, and this counter does not show that.

**Why do new notifications show up under my status line?**
If the `/notifications` command is available for you to run, that is where Claude Code places new notifications: below the status line.